**I'm new to this and joining an Agent Battle session. Do I have to start whatever is in the `event/` folder to get on the leaderboard?**

No, participants don't run it. In Agent Battle, the Claude Managed Agents Minecraft workshop in Anthropic's `anthropics/cwc-workshops` repository, `event/` is the shared event server, and facilitators deploy it. It has four parts: the leaderboard, the wiki MCP (an MCP server that gives an agent a `lookup()` tool), the bot relay and the admin panel. Your bot connects to it using the URL in `.env.event`, which `setup.sh` reads automatically. One exception applies: in solo mode, `setup.sh` starts a local event server for you.